**Q: I have a working Claude Code plugin with everything hard-coded. What are the steps to make it configurable?**

The plugin-settings skill in the plugin-dev toolkit gives a seven-step workflow built around a `.claude/plugin-name.local.md` file:

1. Design the settings schema: which fields, their types and their defaults.
2. Create a template file in the plugin documentation.
3. Add a gitignore entry for `.claude/*.local.md`.
4. Implement settings parsing in hooks/commands.
5. Use the quick-exit pattern, which checks that the file exists and checks the `enabled` field.
6. Document the settings in the plugin README with a template.
7. Remind users that changes require a Claude Code restart.

On the last step, the skill notes that hooks cannot be hot-swapped within a session.